Public trust counts against a root, not in its favor, when you bring your own certificates to an MCP tunnel in Claude Enterprise. The tunnel's certificate authority (CA) has to be a private, self-signed root that is dedicated to the tunnel. An administrator who tries to reuse a root that is publicly trusted won't get it accepted, because Anthropic refuses a publicly trusted root as a tunnel CA.